**Q: I've been out for a couple of weeks and have lost the thread on a project. Is there something in Meeting Memory by Grain that tells me the latest?**

Look at the where-things-stand component. According to the Claude marketplace listing for Meeting Memory by Grain, where-things-stand reconstructs current state from Grain meetings over time. Catching up after time away is one of the cases that the listing names for it. Another is when the user asks where things stand, or what the latest is, on an account, a project, a topic or a person. A question about the latest on your project falls under both of those cases.